**Why a detached bucket's record still can't be deleted**

You detached your customer-owned storage bucket from every workspace, yet Anthropic's record of it, the External Storage, still shows `active` or `draining`. That's expected in Enterprise Frontier Safeguards (beta): any past use by a workspace keeps the record in one of those statuses, and the next step is to reach your Anthropic account team. A delete request sent through the Claude Admin API in this state fails with `error.details.error_code` set to `external_storage_in_use`.